**When policy forbids consent to a third-party multi-tenant app**

Some organizations cannot grant consent to a multi-tenant application run by a third party. Claude for Outlook, which reads mail and calendar data through Microsoft Graph, still works for them. The administrator creates a single-tenant registration in the Microsoft Entra admin center and points the add-in at it, so that approval and Conditional Access policy belong wholly to an app the organization controls. Nothing about the data flow differs, and the Graph token remains inside each user's Outlook client either way. This option is called using your own Entra app.